**Q: I keep seeing Claude Code features broken down by Pro, Max, Ultra, Team and Enterprise. We run through Amazon Bedrock. Which plan column are we?**

None of them. The plan breakdown for Claude Code applies only when you sign in with a claude.ai account, in which case your subscription (Pro, Max, Ultra, Team, or Enterprise) determines which plan features you get. If you authenticate through a cloud provider such as Amazon Bedrock, or with an Anthropic Console API key, the plan comparison doesn't apply, and what you can use depends on your provider instead.

For people who do sign in through claude.ai, one exception matters: in Enterprise organizations with the HIPAA configuration applied, some of the plan features are turned off, so the Enterprise column can list more than such an organization gets.